Six optional settings control how the Anthropic Terraform provider, now in public beta, lists memory stores. Extra `anthropic-beta` header values go in `betas`; creation-time bounds go in `created_at_gte` and `created_at_lte`; `created_by_me` restricts results to the caller's own stores; `include_archived` adds archived stores; and `max_items` caps the number fetched. These six are the arguments of the data source `anthropic_beta_bedrock_memory_stores`.

```hcl
data "anthropic_beta_bedrock_memory_stores" "listing" {
  betas            = var.betas
  created_at_gte   = var.start
  created_at_lte   = var.end
  created_by_me    = false
  include_archived = false
  max_items        = 0
}
```